**Scope of "Allow access to the MCP connector": self-run clients are unaffected**

**Allow access to the MCP connector**, an organization setting in the Claude Console, governs the beta MCP connector, which connects to remote Model Context Protocol (MCP) servers through the `mcp_servers` parameter. It doesn't affect MCP clients that developers run themselves. With the setting off, a developer can keep using MCP tools by running their own client together with the Anthropic SDK's client-side MCP helpers, which convert between MCP types and Claude API types. In Python, `async_mcp_tool` is the helper for tools.